Escape room puzzles rarely need more than a few dozen helper agents to playtest, so the developer of a puzzle design tool added a line to the prompt asking the agent to keep jobs small. She would prefer a limit that the server holds.

Self-hosted Claude Managed Agents has one. With dynamic workflows (in beta), an agent writes a script that starts many agents, and the server executes it as a workflow run that can start 1,000 agents by default. The `workflows.max_agents_per_run` setting is the number of agents that each new run can start. Lower it in the settings file and apply the change to get smaller runs.

How many agents work at the same time is a separate matter, set by `workflows.max_live_threads_per_run` and `workflows.max_live_threads`.